**Q: If I ask Claude for next month's signups with Anthropic's Data Analyst plugin installed, it's meant to hand me one precise number, right?**

No. The plugin's statistical-analysis skill tells Claude to always communicate uncertainty and to provide a range instead of a point estimate. Its model wording is "We expect 10K-12K signups next month based on the 3-month trend", and the wording it rejects is "We will get exactly 11,234 signups next month".

The skill also says when to escalate the forecast to a data scientist. Those cases are non-linear trends, multiple seasonalities, external factors such as marketing spend or holidays, and situations where forecast accuracy matters for resource allocation.